Capacity planning at a podcast network raises two questions about its agents, which commit transcripts and cover art to Git: how many Git requests can run in parallel, and how big can a single upload of commits be?

A self-hosted Claude Managed Agents server has a setting for each. `git.max_concurrent_transfers` (`CMA_GIT__MAX_CONCURRENT_TRANSFERS`) is the most Git requests that one server carries at once. Its default is `32` and its minimum is `1`. The limit applies to each server, so the network tunes it with one server's load in mind.

`git.max_push_bytes` (`CMA_GIT__MAX_PUSH_BYTES`) is the most bytes that one push can send. It defaults to `2147483648`, which is 2 GiB, and can't go below `1048576`. To keep pushes to about 100 MiB, the network would enter `104857600` in the YAML settings file and restart its servers. Git LFS isn't supported as a route for the large files.